**Can I wait until my Claude message thread gets long and add the top-level `cache_control` then? Early turns seem too short to bother.**

Decide at creation instead. On a message thread (beta on the Claude API), the top-level `cache_control` is a fixed field: every request must send the same value as the create request, and a different value returns a 400 error with the code `thread_fingerprint_mismatch`. In Python, put this on the create request and each continue request:

```python
cache_control={"type": "ephemeral"}
```

It asks for prompt caching on each turn. Your hunch about short turns is correct: nothing is cached until the full conversation, together with `system` and `tools`, reaches the minimum cacheable length. The thread itself doesn't cache the prompt, so caching depends on `cache_control`.